A dashboard that reads every `passed` result from claude.ai Security posture as "implemented" can be wrong. An automatic or manual control may count as Passed even though the recommended setting or practice is not in place. This occurs when a person has recorded that the organization accepts the risk of lacking the control and that statement is in effect. The statement is an attestation with the value Accepted risk, `accepted_risk`.